A pottery studio's glaze assistant has two housekeeping steps in its instructions: copy recipes to `/mnt/memory/backup/` with a shell command, and clear hidden files from its notes folder. Neither is safe in a Claude Managed Agents (beta) self-hosted sandbox.

Only memory store directories under `/mnt/memory/` are synced. Other paths there are not scratch space. The worker's file tools refuse to write to them, and anything a shell command writes there never reaches a store, so the backup preserves nothing in any store.

The hidden-file step would remove `.anthropic-memory-store`, the marker file that ties each directory to its store. If the marker is missing or altered and the directory still holds files, the worker doesn't sync the directory, and it doesn't remove it when finishing with the session. Recipes worth keeping belong inside the store's directory, with the marker left in place.